Priya has just taken over as platform lead at a logistics company, and her handover notes don't say which telemetry exports the organization has set up for its Claude API usage. She could message three former owners and piece together their answers, but she wants one authoritative inventory.

The Claude API has a call for this among its beta organization endpoints. List Telemetry Destinations, `GET /v1/organizations/telemetry_destinations`, returns the organization's telemetry destinations, newest first, so the most recent additions sit at the top. Priya can optionally narrow the result to destinations that cover given workspaces with the `workspace_ids[]` query parameter.

```bash
curl https://api.anthropic.com/v1/organizations/telemetry_destinations \
    -H 'anthropic-version: 2026-10-21' \
    -H "Authorization: Bearer $ANTHROPIC_API_KEY"
```

The OpenTelemetry export guide explains destinations themselves in more depth.